# Briefing: The Standard Plugin Example in plugin-dev

**What it is.** Within the GitHub repository anthropics/claude-plugins-official, the plugin-dev plugin has a plugin-structure skill that covers Claude Code plugin architecture. Its standard example builds a plugin named `code-quality` from commands, agents, skills and hooks.

**What it is meant to teach.** The example names five key points:

1. The manifest is complete, with all recommended metadata fields.
2. The plugin has multiple components: commands, agents, skills and hooks.
3. Its skills are rich, with references and examples that hold detailed information.
4. Automation comes from hooks, which enforce standards automatically.
5. The components are integrated and work together cohesively.

**What using it looks like.** The usage illustration starts a `claude` session and invokes the plugin's commands as slash commands. Sample output from `/lint` sorts findings under Critical Issues, Warnings and Style Suggestions, citing file and line. Sample output from `/test` counts passed, failed and skipped tests, gives a coverage percentage, names untested files and describes failed tests.

A second illustration uses ordinary language instead of a command:

```
> Review the changes in src/api/users.js

[code-reviewer agent selected automatically]
```

The resulting sample review rates an SQL injection vulnerability on line 45 as CRITICAL, missing error handling on line 67 as HIGH, and a suggestion to cache user data on line 23 as MEDIUM, explaining each one.

**Where it applies.** The skill recommends the pattern for production plugins built for distribution, for team collaboration tools, for plugins requiring consistency enforcement, and for complex workflows that have multiple entry points.